To teach composing multi-agent systems with Skills and MCP, Anthropic prepared a 45-minute session for Code with Claude 2026, numbered Workshop W5. Anyone looking for the materials will find them on GitHub in anthropics/cwc-workshops under `agent-decomposition/`, with a notice that they are unmaintained and closed to contributions. The example that the session is built around, an agent that manages inventory, is named StockPilot.